Once both of Claude's connector apps have been added to a Microsoft tenant, a Global Administrator who has no Claude account still has to select **Accept** on a consent screen for each one. That screen lists all requested permissions, among them the ones allowing Claude to change content. These links open it, first for M365 MCP Client for Claude and then for M365 MCP Server for Claude:

```text
https://login.microsoftonline.com/YOUR_TENANT_ID/adminconsent?client_id=08ad6f98-a4f8-4635-bb8d-f1a3044760f0
https://login.microsoftonline.com/YOUR_TENANT_ID/adminconsent?client_id=07c030f6-5743-41b7-ba00-0a6e85f37c17
```

The Directory (tenant) ID shown in **Entra admin center > Overview** goes in place of `YOUR_TENANT_ID`. These are the Microsoft 365 connector's admin consent links.